**Q: I registered the refusal fallback middleware on my Claude client, but refusals still come straight back with no retry. I thought it wrapped every call?**

It doesn't wrap every call. The client-side refusal fallback middleware, in beta, acts only on Create a Message calls made through the SDK's beta namespace, whether streaming or not. Any other call passes through untouched, so check first whether your request goes through the beta namespace.

PHP has a case that switching namespaces can't fix. The PHP clients for Amazon Bedrock (`bedrock-mantle`) and for Microsoft Foundry have no beta namespace at all. On those two clients the middleware has nothing to handle, and you need to write the retry for `stop_reason: "refusal"` yourself.